Once an eval runner for a Claude app is allowed to run a failed case again, a single case may have several grades, transcripts and usage records, and the runner must settle which attempt's data is kept. Cost should include all attempts. For the grade, success reached only through a retry is treated as failure unless the developer chooses another rule; this default is strict scoring per attempt.